**After removing a channel from Claude Tag, a colleague still has an artifact that came from it. Did the removal fail?**

Probably not, because some data can outlive a successful removal. An artifact can remain if a person now owns it, or if it was published before the channel got its current ID.

Other leftovers are possible too:

- Some sessions that were restarted or expired, along with their transcripts
- Workspace notes that Claude saved from the channel
- Files on your self-hosted runners
- The memory and other data of a channel shared across an Enterprise Grid

This list isn't exhaustive. The Claude Tag documentation describes other ways to delete data under "Delete data or request deletion". The Claude Tag API makes the same removal as claude.ai; it is in beta and for Claude Enterprise organizations only.